**The Claude Approvals starter policy**

The starter policy is a ready-made `.claude/approvals.yml` for Claude Approvals. Once enforced, it requires two people for a change, and it lowers that to one person when Claude's review passes. Files in a `.claude` folder stay at two people. As written, `mode: observe` only shows what the rules would decide, and deleting that line enforces them.

```yaml
# .claude/approvals.yml
version: 1
mode: observe
rules:
  - purpose: "A change takes two people. When Claude's review passes, one is enough and Claude approves."
    paths: ["**"]
    verdict: { claude: comments, seats: 2 }
    override:
      - { if: "claude/code_review = pass", verdict: { claude: approves, seats: 1 } }
  - purpose: "A change in a .claude folder takes two people."
    paths: ["**/.claude/**"]
    nested: inherit
    verdict: { claude: comments, seats: 2 }
```